**Briefing for Platform Leads: Anthropic's Position on Governing Claude Code Costs**

**Document.** "Manage costs and demonstrate ROI for Claude Code on Google Cloud" was published by Anthropic on October 27, 2026. A webinar with Google Cloud inspired it.

**Framework.** The article proposed three levers. The first, control, builds guardrails that steer usage while avoiding over-restricted access and people blocked by accident. The second, track, gives a granular view of current and coming spend ahead of the bill. The third, prove, identifies the value that token spend produces and attributes its origin.

**Why token use is higher than in chat.** According to Anthropic, chat is a Q&A conversation, whereas Claude Code is an agentic tool doing multistep work. Reading files, running tools and reasoning across an entire task consume more tokens per task.

**Stance on heavy spenders.** Anthropic advised against arbitrary caps. Its reasoning was that costly Claude Code sessions are often the valuable ones and generally belong to power users. It located waste in the long middle of heavy spenders and gave two examples: running a daily routine on Fable when Sonnet can easily handle it, and leaving a forgotten scheduled task to run automatically.

**What developers experience near a limit.** Where Claude Code on Google Cloud is used with the Claude apps gateway, a self-hosted service through which spend caps are set, developers are warned before they are stopped. A CLI warning appears once spend passes 75% of the cap and another once it passes 95%. Those messages are for developers, and admins are the audience for Google Cloud Billing alerts. A developer who reaches the cap receives a 429 from the gateway until the period resets or an admin raises the cap.